`project_id` is the single path parameter of the Delete project endpoint in Anthropic's Compliance API, `DELETE /v1/compliance/apps/projects/{project_id}`. It is a string, and it identifies which Claude project to delete. The value is the project ID in the form that the list endpoint returns it, such as `claude_proj_abc123`. With that example ID, the request path is:

```
/v1/compliance/apps/projects/claude_proj_abc123
```